Incomplete or unclear rule text leaves the next move to the user when a policy redraft is being prepared in Anthropic's claude-for-legal regulatory-legal plugin. Claude is instructed to lay out the choices, which are supplying the full text by pasting it, pointing to the primary source, allowing a web search whose results carry a verify tag, or stopping, and to wait for an answer. The `/regulatory-legal:policy-redraft` skill gives this instruction under the name "no silent supplement", a rule defined in the plugin's CLAUDE.md.